**While `k12-check-for-understanding` runs, will I see Claude narrate which steps it's on and which files it's reading?**

Not according to the skill's instructions. The `k12-check-for-understanding` skill tells Claude to keep the teacher posted in a sentence or two, in a teacher's words: the topic, the grade, what students will be asked to do, and what the teacher is getting. The machinery stays invisible in every message, progress notes included. That covers steps, lookups and connectors, learning components, checks, file names and formats. The skill's model update is "I'll ground this in the standard and the common errors for it, then build the check and a guide for reading responses", and its counterexample is "Reading the math build guidance required by Step 0."